**Writing a runbook: what is one-time work and what recurs?**

*I administer Keycloak, and it will accept the workload authorization grants that our self-hosted Claude Managed Agents deployment signs. I'd also like to tune a few defaults while I'm in there.*

Split the runbook in three. Realm setup (the realm, the identity provider, the deployment's client and the `platform` claim policy) happens once per MCP server. After that you add the server's scopes and its agents. The scope steps come back whenever a new scope appears, and the agent steps come back for each new agent or subagent. Another MCP server or another deployment starts from the top with its own realm.

Leave the tuning out. Any Keycloak default that the setup steps don't change should stay as it is.